**Getting an IRAC essay graded without a rewrite**

Students who practice the IRAC essay format (issue, rule, application, conclusion) can get their work assessed by Anthropic's claude-for-legal Law Student Plugin. The grading looks at the essay's structure, the issues, the rules and the analysis, and patterns are followed from one session to the next. What the student will not receive is a rewritten version of the essay, since the skill never produces one. The command is `/law-student:irac-practice`.